**What does the grader's output look like in the Claude Cookbook RAG evaluation? I want to parse it.**

In the recorded end-to-end evaluation of the Claude Cookbook's Retrieval Augmented Generation (RAG) guide, published July 2, 2024, Claude 3 Haiku generated the answers and Claude 3.5 Sonnet acted as the judge. For each question, the judge compared the Generated Answer with a reference, called the Correct Answer. Its verdict was an `<explanation>` followed by an `<is_correct>` value of `true` or `false`, both wrapped in `<content>` tags:

```
<content>
<explanation>The Generated Answer is correct. ...</explanation>
<is_correct>true</is_correct>
</content>
```

A rejected answer ended with `<is_correct>false</is_correct>` instead. Read the `<is_correct>` tag to get the pass or fail result, and read `<explanation>` to see why the judge decided that way.